`client.messages.batches.create(requests=[...])` is the Claude API Python SDK call that creates a batch of PDF requests through the Message Batches API. Every item in `requests` carries a `custom_id` and a `params` object, and `params` holds the usual Messages API fields `model`, `max_tokens` and `messages`. Here `pdf_data` is a base64-encoded PDF string.

```python
import anthropic

client = anthropic.Anthropic()
message_batch = client.messages.batches.create(
    requests=[
        {
            "custom_id": "my-first-request",
            "params": {
                "model": "claude-opus-5-6",
                "max_tokens": 1024,
                "messages": [
                    {
                        "role": "user",
                        "content": [
                            {
                                "type": "document",
                                "source": {
                                    "type": "base64",
                                    "media_type": "application/pdf",
                                    "data": pdf_data,
                                },
                            },
                            {"type": "text", "text": "Extract 5 key insights from this document."},
                        ],
                    }
                ],
            },
        },
    ]
)
```